SECURITY.md in the anthropics/claude-ai-mcp GitHub repository is the security policy for that repository, which covers MCP (Model Context Protocol) integration in Claude.ai. It asks anyone who discovers a security vulnerability related to Claude.ai or MCP integration to report it through Anthropic's responsible disclosure program, found at https://www.anthropic.com/responsible-disclosure. The policy also rules out one channel in explicit terms: "Please do not report security vulnerabilities through public GitHub issues."